Marguerite leads a documentation team and is reviewing a sample setup command before her engineers borrow from it. She wants to know what a user would be asked and what each choice means.

The command is `create-settings-command.md`, an example from the plugin-dev toolkit in Anthropic's claude-plugins-official repository. It asks two single-choice questions through the AskUserQuestion tool. The first is "Enable plugin for this project?", answered Yes ("Plugin will be active") or No ("Plugin will be disabled").

The second is "Validation mode?", which offers three levels. Strict means "Maximum validation and security checks". Standard means "Balanced validation (recommended)", the only option marked as recommended. Lenient means "Minimal validation only". Both answers feed the `.claude/my-plugin.local.md` settings file that the command writes.